**Briefing for a product owner: what you accept when you approve async tools in Claude Managed Agents**

Your engineers propose async tools for the provisioning agent, which runs on Claude Fable 5.1 in Claude Managed Agents. The feature is in beta. Here is what the decision involves.

**The gain.** Async tools pay off when tool calls are slow. During a deploy lasting several minutes, the agent can draft the release note and answer questions. If the engineers find that all the agent's calls are short, decline the proposal, because a session without the feature is simpler.

**The reach.** Built-in, MCP, and custom tools are all included. A call to any of them can proceed while the agent carries on.

**The limit that stays.** Running in the background does not extend a call's deadline. Each call keeps its time limit, and only calls that run as MCP Tasks are exempt.

**The risk.** The agent calls tools through short scripts that it writes. A *stop* halts the agent, and it can come from the budget, a refusal, or many kinds of error. After a stop, those scripts usually stay open. A halted agent is therefore no proof that its work has wound down. Ask the team to go through safe use of async tools before building, especially since this agent's tools deploy, and the same applies to any tool that makes a payment.

**The data.** A session is a stateful resource, and its transcript remains until someone deletes it. Zero data retention (ZDR) is not available for the feature, unless you run self-hosted Managed Agents under Legacy ZDR.